**What to do when Claude declines a request**

*Occasionally a Claude API call comes back with `stop_reason` set to `refusal`. I've been treating it as a dead end. Is there any way to try again?*

You can retry the refused request on a fallback model, meaning another model that receives the request after the first one declined. That retry can happen server-side, or you can perform it in your own client. A `refusal` is a stop reason in a successful Messages API response, not a 4xx or 5xx error, so check the response body for it and read `stop_details` there. If the request enables Resumable Messages (beta), follow that feature's steps for handling `refusal` instead.